# How to Bring Up a Zoom Meeting SDK App on Android

These steps follow the Meeting SDK Android runbook in the partner-built Zoom plugin for Claude, from gathering credentials to a first working meeting.

**Gather the credentials.** The runbook lists what the integration needs:

- the Meeting SDK app credentials, which are a Client ID and Secret
- a Meeting SDK signature/JWT generated by your backend
- the meeting identifiers, `meetingNumber` and password
- a ZAK, the credential used for host start flows, when needed

**Start with the default interface.** Pick the default/full UI at the outset. The runbook puts a custom UI later, after the join or start flow has become stable.

**Run the lifecycle in order.** The runbook gives four steps:

1. Initialize the SDK and register event handlers.
2. Authenticate the SDK session or token.
3. Join or start the meeting or webinar with credentials suited to the role.
4. Handle in-meeting events and updates to network and media state.

**Probe the result.** Three quick probes test whether the setup works. First, initialization and authentication should succeed before the app attempts to join or start. Second, the join/start flow should complete once on the target platform without stale state. Third, the core media controls for audio, video and share should respond to the expected events.

The probes line up with the lifecycle. The first covers steps 1 and 2, the second covers step 3, and the third exercises the in-meeting behavior of step 4.